A freelance web developer, Yusuf, toggles the speed setting in Claude Code in the middle of a task and can't tell when it will take hold.

The `/fast` command changes fast mode, and Claude Code runs it as soon as it is sent, even while Claude is working. The speed changes by his next turn. When he turns fast mode off, the speed can change sooner than that.

A separate timing covers the model. If turning fast mode on also switches his model, Claude Code uses the new model from its next request in the running turn. In that case Yusuf should expect the model to change during the current task, while the speed change arrives by the next turn.